`creating-financial-models` is a custom skill in Anthropic's claude-cookbooks GitHub repository, stored at `skills/custom_skills/creating-financial-models/SKILL.md`. A skill is an organized package of instructions, executable code and resources that gives Claude specialized capabilities. This one carries the title "Financial Modeling Suite" and serves investment analysis, valuation and risk assessment. Its front matter reads:

```yaml
---
name: creating-financial-models
description: This skill provides an advanced financial modeling suite with DCF analysis, sensitivity testing, Monte Carlo simulations, and scenario planning for investment decisions
---
```

DCF stands for discounted cash flow.